`UpdateSkill`, `DisableKey` and `RemoveTelemetryDestinationWorkspace` each authorize a `DELETE` route on Claude Platform on AWS without carrying `Delete` in their names. `UpdateSkill` covers `DELETE /v1/skills/{id}/versions/{version}`, which removes one version of a skill. `DisableKey` covers `DELETE /v1/organizations/external_keys/{id}`. `RemoveTelemetryDestinationWorkspace` covers `DELETE /v1/organizations/telemetry_destinations/{id}/workspaces/{workspace_id}` and applies only on a destination whose **Workspaces** option is **Selected**. The three AWS IAM actions live in the `aws-external-anthropic` namespace.